An agent described as "search the web and read pages to compare open-source libraries" plainly needs web access, while an open-ended helper does not qualify and keeps the web tools off. Claude Managed Agents switches `web_fetch` and `web_search` separately. For the research job, PHP code (SDK 1.0.0 or later) sets `enabled: true` on both entries in the toolset's `configs` array, using `BetaManagedAgentsWebFetchToolConfigParams` and `BetaManagedAgentsWebSearchToolConfigParams`.

```php
configs: [
    BetaManagedAgentsWebFetchToolConfigParams::with(enabled: true),
    BetaManagedAgentsWebSearchToolConfigParams::with(enabled: true),
],
```

Setting `enabled: false` on an entry turns that tool off.